Adding an IAM role to an already-created agent is not possible on Claude Platform on AWS. A team that wants to put such an agent on a cron schedule with a Claude Managed Agents scheduled deployment (beta) has to create a second agent and give it the role during creation. That step must happen outside the Claude Console, which cannot set the role. The field that carries the role is `execution_identity`.